**Runbook: periodic health check for production Agent Skills on the Claude API**

Use this runbook for Agent Skills (instruction directories that Claude loads for a workflow) that are already deployed. Workflows and models both evolve, so a Skill that passed once can drift or regress.

**Step 1: Gather evidence.** Pull your application's logs of which Skills were included in requests. The Skills API does not currently offer usage analytics, so this record exists only if you built it. Add the feedback collected from users.

**Step 2: Rerun the evaluations.** Repeat them on each model your organization uses among Haiku, Sonnet, and Opus, because a Skill's effectiveness varies by model.

**Step 3: Read the transcripts and the results.** For instruction following, check whether Claude carried out the Skill's directions accurately, and flag skipped validation steps or wrong libraries. For output quality, check that results are correct and useful, and flag reports with formatting errors or missing data.

**Step 4: Choose the action.**

| Finding | Action |
| --- | --- |
| Trigger accuracy is falling | Update the description or instructions |
| Skills conflict when loaded together | Consolidate the overlapping Skills or narrow their descriptions |
| Output quality stays low | Rewrite instructions or add validation steps |
| Failures continue across updates | Deprecate the Skill |

**Step 5: Check the workflow itself.** A changed workflow calls for an update even if scores are steady, and a retired workflow calls for deprecation.

**Step 6: Gate the fix.** Promote a revised version only after the entire evaluation suite passes.